**Q: Got a prompt for complex, open-ended research with Claude? Something more methodical than "look into this."**

Anthropic's sample prompt for complex research tasks with Claude's latest models is this:

```text
Search for this information in a structured way. As you gather data, develop several
competing hypotheses. Track your confidence levels in your progress notes to improve
calibration. Regularly self-critique your approach and plan. Update a hypothesis tree or
research notes file to persist information and provide transparency. Break down this
complex research task systematically.
```

It asks for four habits: holding several rival hypotheses, recording confidence levels for better calibration, critiquing the approach and plan at regular intervals, and maintaining a hypothesis tree or notes file that preserves information and keeps the work transparent. With that structure, Claude can move through large corpora methodically and critique its findings iteratively.